Reporting settings, scheduled reports, subscriptions and automated delivery are the four places to check when trying to learn whether a business tool can send out its data automatically on a timetable. Finding such a feature means the owner can have a report emailed or a CSV dropped regularly. Claude is given this list of locations by the discovery guide of the build-connector skill, which belongs to Anthropic's small-business plugin in the anthropics/knowledge-work-plugins repository on GitHub.